Seeing cost basis broken down by asset and wallet in TRES Finance requires a query that returns a row for each asset in each wallet, with the cost detail nested inside. That detail sits in a `costBasis` field drawn from `FifoCostBasisQuery`. The tres-cost-basis skill rules out `organizationBalance` for the job and directs Claude to `assetBalance`.

```graphql
query AssetBalanceWithCostBasis($limit: Int, $offset: Int) {
  assetBalance(limit: $limit, offset: $offset) {
    results {
      asset { symbol }
      costBasis { totalCost cogs proceeds }
    }
  }
}
```